**I'm brand new to this and keep seeing "text embedding" while learning to build RAG with the Claude API. What does it actually mean?**

A text embedding is a numerical representation of the meaning contained in a piece of text. You can think of it as a conversion of words and sentences into a format that computers can work with mathematically.

For example, "I'm very happy today!" and "That movie wasn't great" would each become a list of numbers, with values such as 0.279 or -0.05. In a RAG (retrieval-augmented generation) pipeline, semantic search uses embeddings of the user's question and of each chunk of your document to capture what they mean, which is how it finds the relevant chunks.